**Q: We have both managers and frontline reps. What would each group use Attention for day to day?**

Anthropic's case study on Attention, an AI sales platform with Claude as its reasoning engine, describes different uses for the two groups. Sales leaders ask complex questions, for example "Generate a report on why we lost deals to Competitor X last quarter." They can also configure automated triggers that surface churn risk, the risk of losing a customer, before the customer is gone.

Individual contributors use it to remove repetitive work. Claude analyzes call transcripts to fill CRM fields in Salesforce or HubSpot, then drafts follow-up emails that reference specific pain points raised in the conversation.